The `previous_otlp_*` and `new_otlp_*` fields of `org_cowork_otlp_settings_updated`, the Claude Compliance API activity for updates to an organization's Cowork OpenTelemetry export settings, are all nullable. They cover the endpoint, protocol, resource attributes and content capture. Null has two possible causes: the setting is unset, or this particular update did not modify it. A null `new_otlp_protocol`, for instance, does not by itself show that the organization has no export protocol configured.